**Q: When the design-system skill in Anthropic's Design plugin says "patterns," it only means forms and navigation, doesn't it?**

Those are two of four kinds. In the design-system skill, patterns are common UI solutions that combine components, components being the reusable UI elements of a design system. Forms cover input groups, validation and submission. Navigation covers the sidebar, tabs and breadcrumbs. The two kinds you left out are data display, which includes tables, cards and lists, and feedback, which includes toasts, modals and inline messages. The skill lives in the Design plugin of Anthropic's knowledge-work-plugins repository on GitHub, and `/design-system extend [pattern]` is its command for designing a new component or pattern.